**Q: I run a small shop and I'm new to all this. Can the Adobe for Creativity plugin help me put together a sale announcement that fits my brand?**

On-brand content is one of the uses named in the Claude marketplace listing for Adobe for Creativity, a plugin that brings together Adobe Creative Cloud tools for images, vectors, design, and video. The example given there is close to your situation:

"Make an Instagram story for my boutique sale from the design library."

That sample request contains three pieces of information. It states the format, which is an Instagram story. It states the occasion, a boutique sale. It also says where to draw from, namely the design library.